Version 0.1.0 of the Anthropic Terraform provider changes custom-tool permissions without showing it. Updating an agent on that version resets a custom tool's permission policy that was set outside Terraform to `always_allow`. The reset happens even when the update doesn't touch the tool, and nothing about it appears in the plan.